The final quiz of AI Fluency for Builders on Claude Academy revisits three areas of the course. The first is the 4D Framework together with the builder's toolkit. The second is writing product requirements and acceptance tests with AI. The third is how to evaluate what AI produces. These topics are spread over 8 questions, with 80% or higher needed to pass.